**How to run a web task with Cowork's built-in browser**

These steps follow Anthropic's description of the browser that is built into Cowork in the Claude desktop app. The example task is collecting figures from a dashboard that requires a login.

1. **Choose the browser.** Open the Claude desktop app and go to Settings > Cowork. That is the place where you pick which browser Claude uses for Cowork.

2. **Give Claude a task that involves a website.** In this example, you ask Claude to pull numbers from the dashboard. Filling in a form is another kind of job that the built-in browser handles.

3. **Look to the side panel.** Once the task needs the site, the built-in browser opens there. Claude then navigates, reads the pages, clicks and types as the job requires.

4. **Log in one time.** The dashboard in this example asks for a sign-in. Anthropic states that sign-ins are shared across Cowork sessions, so a single login is enough, and a later Cowork session that returns to the same dashboard can use it.

To change which browser Claude uses afterward, return to Settings > Cowork in the desktop app.